A localization firm wants several agents working on a software manual at once, some drafting chapters and others checking them. The developer fears that agents will clobber each other's edits, and the project runs on a tight budget.

Claude Opus 5 coordinates teams of subagents well. A subagent is a helper agent to which the main agent delegates part of a task. Claude Opus 5 is effective with writer-verifier patterns, where one agent produces work and another checks it, and it shows few cases of agents overwriting each other's work. That matches the drafting-and-checking plan. Because this workload is cost-sensitive, the developer should cap delegation, for example by setting a deterministic limit in the harness (the code that runs the agents) on how many agents can be launched.